# Rewriting three regexes for the `pattern` keyword

A freight company extracts shipment data with structured outputs, the Claude API feature that holds output to a JSON Schema. Three regexes copied from an older validator use syntax that `pattern` does not support.

**Container code: `\b[A-Z]{4}\d{7}\b`.** Word boundaries (`\b` and `\B`) are unsupported. Anchoring with `^...$` is supported, as are partial matches, so the field becomes `^[A-Z]{4}\d{7}$`. The supported toolkit also includes the classes `[]`, `.`, `\d`, `\w` and `\s`, groups written `(...)`, and the quantifiers `*`, `+`, `?` and simple `{n,m}`.

**Contact address: `^(?=.*@).+$`.** Lookahead and lookbehind assertions such as `(?=...)` and `(?!...)` are unsupported. No regex is needed here, because `email` is a supported string format. The other nine are `date-time`, `time`, `date`, `duration`, `hostname`, `uri`, `ipv4`, `ipv6` and `uuid`.

**Lane code: `^([AB])\1$`.** Backreferences such as `\1` are unsupported. Only two values are legal, so `enum` does the job, and the output matches an `enum` or `const` value exactly. Those values must be strings, numbers, booleans or nulls, since a complex type inside an enum returns a 400 error.

```json
{
  "type": "object",
  "properties": {
    "container": { "type": "string", "pattern": "^[A-Z]{4}\\d{7}$" },
    "contact": { "type": "string", "format": "email" },
    "lane": { "type": "string", "enum": ["AA", "BB"] }
  },
  "required": ["container", "contact", "lane"],
  "additionalProperties": false
}
```

Complex `{n,m}` quantifiers with large ranges are unsupported too, and complex patterns in general might end in a 400 error. The schema limitations are shared by JSON outputs and strict tool use (`strict: true` on a tool), though some rules and limits differ on Claude 5.5 and earlier models.